`/firetiger:monitor-deploy` tracks deployments for users of the Firetiger plugin in Claude Code. It works by commenting `@firetiger` on pull requests (PRs). The agent then monitors health over a window that runs from 10 minutes to 72 hours after the deploy, and it reports issues directly on the PR.

```
/firetiger:monitor-deploy
```